A freelance web developer has inherited a client's old online shop. The client has two requests: find whatever is technically wrong with the site, and find out how the shop comes across when people ask AI assistants about it.

The Website Auditor plugin for Claude handles both jobs. Its listing describes it as checking and monitoring how a website shows up in four assistants: ChatGPT, Perplexity, Claude and Gemini. Next to that, it runs a standard technical audit in four areas:

- SEO (search engine optimization)
- security headers
- broken links
- performance

Since the plugin monitors as well as checks, it suits both a first look at the shop and watching it afterward. Its tools include `run_audit`, `get_ai_visibility` and `track_site`. Auditing one's own site needs a Website Auditor subscription, priced at $10/month.